**Reading `input_tokens: 50` correctly**

An `input_tokens` value of 50 in a Claude API response does not mean that the prompt was 50 tokens long. Under prompt caching, the field counts only tokens after the last cache breakpoint. One such request can report:

* `cache_read_input_tokens`: 100,000
* `cache_creation_input_tokens`: 0
* `input_tokens`: 50

Here the user message contributed the 50 tokens, nothing new was written to the cache, and the large cached prefix was read back. The request processed 100,050 input tokens in total, which is the expected pattern when caching is effective.